**We run on Claude Platform on AWS. Do I just hit api.anthropic.com with a bearer key to read Compliance Settings?**

On Claude Platform on AWS, the request goes to a regional host, `aws-external-anthropic.$AWS_REGION.api.aws`, and is signed with AWS SigV4 using your AWS credentials:

```bash
curl https://aws-external-anthropic.$AWS_REGION.api.aws/v1/organizations/compliance_settings \
    -H 'anthropic-version: 2026-10-21' \
    --aws-sigv4 "aws:amz:$AWS_REGION:aws-external-anthropic" \
    --user "$AWS_ACCESS_KEY_ID:$AWS_SECRET_ACCESS_KEY" \
    -H "x-amz-security-token: $AWS_SESSION_TOKEN" \
    -H "anthropic-workspace-id: $ANTHROPIC_AWS_WORKSPACE_ID"
```

The path, `/v1/organizations/compliance_settings`, matches the one on the Claude API. The differences are the host, the `--aws-sigv4` signing with your access key ID and secret, the session token in `x-amz-security-token`, and the workspace ID in `anthropic-workspace-id`. The returned `state` shows whether the Compliance API is enabled for your organization.